While planning a fresh Docker Compose deployment, a developer at a language-translation bureau learns that the organization already has an older connection from claude.ai to its glossary MCP server. Nobody remembers when it was made or what kind it is.

The tunnel's page in claude.ai answers that. An existing MCP tunnel is a research preview tunnel if its page shows any of these signs:

- A **Beta** badge appears.
- **Beta token** appears.
- There is no **Connect tokens** section.

A single sign is enough to identify it. The bureau's page has no **Connect tokens** section, so this is a research preview tunnel. The developer therefore reads "Upgrading from research preview" first, before following the Claude Enterprise steps for deploying the tunnel stack on a Linux host with Docker Compose.